API keys, workspaces, and Claude Console settings that belong to a first-party Anthropic organization don't carry over to a Claude Platform on AWS organization. A team making the move creates its workspaces inside the new organization and switches each application to Claude Platform on AWS authentication, which uses AWS credentials or API keys generated in the AWS Console.